Omar is on call for a small analytics product and has to remove one stray item from an agent session right now. He has a terminal, an Anthropic API key and both IDs, but no application code handy.

A single curl command against the Claude API's beta Delete Session Resource endpoint for Managed Agents is enough:

```bash
curl https://api.anthropic.com/v1/sessions/$SESSION_ID/resources/$RESOURCE_ID \
    -X DELETE \
    -H 'anthropic-version: 2026-10-21' \
    -H 'anthropic-beta: managed-agents-2026-04-01' \
    -H "Authorization: Bearer $ANTHROPIC_API_KEY"
```

Omar first sets `SESSION_ID`, `RESOURCE_ID` and `ANTHROPIC_API_KEY` in his shell. The command passes the API key as a Bearer token in the `Authorization` header, and it sends no request body, since the URL identifies both the session and the resource. On success he gets a 200 response whose `type` is `"session_resource_deleted"`.